**Q: Our Claude API cost review turned up nothing worth changing. It feels like a failed exercise, so should I add some small tweak to have something to show?**

Don't add one. The `/claude-api cost-optimize` workflow ranks levers (individual cost-reduction techniques) by their savings ceiling and applies a ranking floor that a lever must clear. When none clears it, the changes deliverable is "no changes recommended", and the workflow counts that as a successful outcome. Saying so plainly is preferred to manufacturing a lever.

Your report still has content: the assumptions, the token profile, and the levers skipped with the reason for each. The same "no changes recommended" statement can fill the closing section on next steps and approvals.